An app that deletes Zoom cloud recordings needs the `recording:write` scope, whereas one that views or downloads them needs `recording:read`. This pairing of tasks and scopes is given under Required Scopes in the REST API recordings reference of the Zoom plugin for Claude, found in the `partner-built/zoom-plugin` directory of the anthropics/knowledge-work-plugins GitHub repository.